**A stop reason for the context window, added to the C# SDK in July 2026**

C# code that branches on why a Claude API response stopped gained one more case to consider on 2026-07-23. On that date, release 12.38.0 of the Anthropic C# SDK introduced a new stop reason whose name refers to the model's context window being exceeded. Its identifier is `model_context_window_exceeded`.